**Kept write roots that overlap an exclusion in srt**

An inheriting allow on a write root kept from an earlier session would reach an excluded store if that root were the exclusion itself, sat inside it, or sat above it. To prevent this, Anthropic Sandbox Runtime (srt) on Windows (alpha) drops such roots when the profile read grant runs; srt would in any case refuse a session requesting one of them. The grant lists the dropped roots in its output and in its result under `forgottenRoots`.